**What analytics does the Flipsnack connector for Claude expose?**

It reads analytics at three levels. For a single flipbook collection, it reports impressions, views, time spent and downloads, with an optional date range and per-page breakdown. For a single reader, it reads the analytics of that one reader of a collection. For the whole Flipsnack account, it reads totals. The connector's tool list includes `collection_get_stats`, `collection_get_reader_stats` and `user_get_stats`. Every call is limited to the Flipsnack account you signed in with through OAuth.